# Decision Guide: Which Claude Code Control Fits the Problem (2.1.7 to 2.1.19)

**Do MCP tool descriptions crowd the context window?** Claude Code 2.1.7 addressed this by default for all users through MCP tool search auto mode. Descriptions that exceed 10% of the context window are deferred and found through the MCPSearch tool rather than loaded upfront.

- To change the point at which the mode turns on, use the `auto:N` syntax from 2.1.9. N is the context window percentage, from 0 to 100.
- To disable the behavior, add `MCPSearch` to `disallowedTools` in settings.

**Should plan files live somewhere else?** Use `plansDirectory`, a setting added in 2.1.9 that customizes where plan files are stored.

**Does a commit or PR need to be traced to its session?** Version 2.1.9 added session URL attribution for commits and PRs created from web sessions.

**Are turn duration messages unwanted?** The `showTurnDuration` setting, added in 2.1.7, hides lines such as "Cooked for 1m 6s".

**Does an approval need a comment attached?** Version 2.1.7 added the ability to provide feedback when accepting permission prompts.

**Was the previous task system still needed?** Version 2.1.16 introduced a new task management system whose new capabilities included dependency tracking. In 2.1.19, the environment variable `CLAUDE_CODE_ENABLE_TASKS` was added, and the value `false` kept the old system temporarily.